Several telemetry and configuration-refresh settings in Claude Desktop on 3P map to keys grouped under Telemetry & updates, and the Admin Console supports all of them. Exporting traces is `otlpTracesEnabled`, content capture is `otlpContentCapture`, and the telemetry attribute length limit is `otlpAttrMaxChars`. Rating chats belongs to `rateChatsEnabled`. The configuration re-check interval is `configRecheckIntervalMinutes` and the configuration relaunch window is `relaunchEnforcementHours`. Keeping only the organization ID and restrictions on disk is `disableLocalConfigCache`.